# The usage estimate in Claude Code's resume dialog

A Claude Code session is a saved conversation tied to a project directory, and reopening a long one has a cost against your plan's usage limit. On Pro, Max, and Ultra plans, the CLI can show a dialog titled "Resume this conversation?" in two situations: when you resume a long conversation after a long break, and when you resume it on a different model.

The dialog displays an estimate. That number is the share of your 5-hour usage limit that the saved conversation would use by itself. Whatever you have already spent is not part of it. The estimated share is used at the moment you type or send your first message after selecting **Resume**.

The choice depends on whether your next task still needs the saved conversation. If it does, select **Resume** and keep working there. If it doesn't, select **Start a new conversation**; the estimate doesn't apply to your first message in the new one. The saved conversation stays reachable, because running `/resume` at the prompt reopens it later. When the option's text says that Claude can look up this conversation, you can also keep referring to the earlier work from the new conversation.

Claude Code may show a different dialog that offers **Resume from summary**. Selecting it continues from a saved background summary, which uses less of your limit. That dialog also has a **Don't ask again** option whose reach is wider than the dialog it sits in: it turns off the "Resume this conversation?" dialog too.